Lost work or a 400 error during a multi-step server tool turn on the Claude API can come from sending only the latest partial response. Continuations contain just the newly produced content, so overwriting an earlier partial response with a later one removes part of the turn. The fix is to accumulate: keep in `messages`, in sequence, every response whose stop reason was `pause_turn`.